**Order of operations: tool answers first, message second**

When tool calls are waiting on your client in Claude Managed Agents (beta), deal with them before writing to the agent. This matters after an interrupt, when you may want to tell the agent to stop or continue its workflow runs while a run's thread still has a call pending. Unless the session has async tools, which can let the message through, the API rejects the `user.message` with a 400. The state that triggers the rejection is a session status of `idle` with `requires_action` as its stop reason.